**`initial_events` on `sessions.create`**

`initial_events` is an argument of `client.beta.sessions.create` in the Claude Python SDK. Passing it creates a Claude Managed Agents session that is already running, so the session and its first turn start in one request. The list can hold a `user.message` event with text content. Here `agent` and `environment` were created earlier, and `BETAS` holds the values for `betas`.

```python
session = client.beta.sessions.create(
    agent=agent.id,
    environment_id=environment.id,
    title="OTel cookbook demo",
    initial_events=[
        {
            "type": "user.message",
            "content": [{"type": "text", "text": "Find the latest version of acme-billing."}],
        }
    ],
    betas=BETAS,
)
```